# The Evaluator-Optimizer Workflow

Among the agent patterns in the Claude Cookbook is the evaluator-optimizer workflow, published on December 19, 2024. It divides work between two LLM calls. The first call, the generator, produces a response to a task. The second call, the evaluator, judges that response and writes feedback. The feedback returns to the generator, which tries again, and the two calls alternate in a loop.

## Conditions for using it

The pattern is particularly effective under two conditions. The task should have clear evaluation criteria, so that the evaluator has something definite to check. The task should also gain value from iterative refinement, meaning that a later draft is worth more than the first one.

Two signs indicate a good fit. One concerns the generator: its responses can be demonstrably improved when feedback is provided. The other concerns the evaluator: the LLM can provide meaningful feedback itself.

## Structure of the Python implementation

The recipe is written in Python and starts with one import:

```python
from util import extract_xml, llm_call
```

`llm_call` sends a prompt to the model and returns the response. `extract_xml` takes a response and a tag name and returns the content of that XML tag. Three functions are built on these helpers:

```python
def generate(prompt: str, task: str, context: str = "") -> tuple[str, str]:
def evaluate(prompt: str, content: str, task: str) -> tuple[str, str]:
def loop(task: str, evaluator_prompt: str, generator_prompt: str) -> tuple[str, list[dict]]:
```

`generate` makes the generator call, `evaluate` makes the evaluator call, and `loop` alternates between them. A caller supplies the task and the two prompts, then starts the workflow with `loop(task, evaluator_prompt, generator_prompt)`.